**Which `AnthropicClient` property takes my tracer provider in C#?**

*I assumed that I'd pass my OpenTelemetry tracer provider to the Anthropic C# SDK's client as an option, but I can't find the property. What's it called?*

No such property exists. The Anthropic C# SDK has no tracer-provider option. The connection is made on the provider instead: the SDK's spans go to every tracer provider that adds `com.anthropic.sdk.csharp*` with `AddSource`.

```csharp
using var tracerProvider = Sdk.CreateTracerProviderBuilder()
    .AddSource("com.anthropic.sdk.csharp*")
    .AddConsoleExporter()
    .Build();

AnthropicClient client = new();
```

Notice that `tracerProvider` is never handed to `client`. If your application builds two providers and both add that source, the spans for your Claude API calls go to both of them.